`slack_workspaces()` is the beta resource for Claude Tag Slack workspaces in the Anthropic Rust SDK, reached as `client.beta().organization().claude_tag().slack_workspaces()`. It has exactly three methods: `retrieve` fetches one workspace, `update` changes one, and `list` returns a page of them. Neither `create` nor `delete` exists on this resource. Its neighbor `slack_channels()` differs on this point, because Claude Tag Slack channels have both of those methods.

```rust
let workspaces = client.beta().organization().claude_tag().slack_workspaces();
// methods: retrieve, update, list
```